**The `email` filter of List Users (Claude API)**

`email` is an optional query parameter of List Users, the Claude API endpoint `GET /v1/organizations/users` that lists an organization's members. It filters the results by user email, and its value is a string in email format. The response keeps its usual shape, with matching members returned as `OrganizationUser` objects in the `data` array.

```bash
curl "https://api.anthropic.com/v1/organizations/users?email=user@example.com" \
    -H 'anthropic-version: 2026-10-21' \
    -H "Authorization: Bearer $ANTHROPIC_API_KEY"
```